**What comes bundled with `AnthropicFullAccess` for flagged messages?**

*We attach `AnthropicFullAccess` to several senior engineers on Claude Platform on AWS. Somebody said it reaches messages caught by safety monitoring. True?*

It does. The Safety Cases API is what a team uses to review messages that automated safety monitoring flagged, and `AnthropicFullAccess` is the one managed IAM policy that includes its four actions:

```text
aws-external-anthropic:RevealAccountComplianceReviewCases
aws-external-anthropic:RevealAccountComplianceReviewNotices
aws-external-anthropic:RevealAccountComplianceReviewItem
aws-external-anthropic:RespondToAccountComplianceReviewCase
```

No other managed policy carries them. Check each engineer who holds `AnthropicFullAccess` against this bar: these actions belong only with principals you trust with all of your organization's Safety Cases and flagged messages.